**Closing a browser tab through the Claude Messages API**

Shutting a tab with the Claude Messages API's browser toolset takes one piece of information, the ID of that tab. It is passed as a string in `tab_id`, and the input has no other fields. With a placeholder for the ID, the whole input is:

```json
{ "tab_id": "..." }
```

That object has the type `BrowserCloseTabInput`, and the tool that receives it is `close_tab`.